**Can the Claude analytics API tell me when a project was set up? Some of my rows have nothing in that field and I'm wondering if it's a bug.**

The `created_at` field on each Get Chat Project Usage row gives the project's creation time as an RFC 3339 timestamp, a standard date-time format that looks like `2019-12-27T18:11:19.117Z`.

An empty value is expected behavior in one case: `created_at` is null when the project was deleted before attribution was recorded. Its type is string or null, so check for null before handing it to a date parser. These rows come from `GET /v1/organizations/analytics/apps/chat/projects`, a beta Claude API endpoint that is open to Claude Enterprise organizations and needs a key with the `read:analytics` scope.